The Adobe Workfront plugin for Claude provides four tools for working with approval workflows:

- `approvals_get_approval_info`
- `approvals_create_or_update_approval_workflow`
- `approvals_create_approval_from_template`
- `approvals_delete_approval_stage`

Their names point to getting information about an approval, creating or updating an approval workflow, creating an approval from a template and deleting an approval stage. All four appear in the plugin's tool list in the Claude marketplace.